**If someone chats steadily for half an hour, does the Claude message thread die at minute five?**

It doesn't. In message threads (a Messages API beta), the 5 minutes run from the thread's last request, and each response that the API stores restarts them. A user who sends something every minute or two keeps renewing the window, provided those turns get stored. A longer pause lets the thread expire, and the next continue request returns a 404 with `thread_not_found`, which you handle by replaying your own copy of the conversation. Removal is automatic too: the API deletes a thread no more than 1 hour after its last use. No API exists for you to list, read or delete a message thread yourself.